Before choosing an architecture, the makers of a news-monitoring service want to know whether Claude can query several feeds in a single reply on Claude Platform on AWS, and whether the answer changes if they prototype in Managed Agents.

The capability is parallel tool use, in which one response carries multiple tool calls. Three platforms share the same support: the Claude API, Claude Platform on AWS, and Claude Models on Google Cloud (Anthropic managed).

| API | Status | Models |
| --- | --- | --- |
| Messages API | Available | All models |
| Managed Agents | Beta | All models |

Either route gives the service several feed queries per reply, whichever model it picks, with the Managed Agents route in beta. Control also differs: the Messages API has it on by default and accepts `disable_parallel_tool_use: true` inside `tool_choice` to turn it off, whereas Managed Agents keeps it always on.